A Grafana Cloud instance and a self-hosted Grafana instance can each be connected to Claude Code with the same plugin. Both kinds are supported, provided the user has Docker and a service account token for the Grafana in question. The plugin that handles the two is listed in the Claude marketplace under the name Grafana (self-hosted).